US executive orders change from one administration to the next, so current policy has to be verified before anyone relies on it. A second federal item to monitor is a possible notice-and-comment rule in the area of the EEOC's 2023 AI guidance, which remained in effect as of May 2026. Both points are recorded in `references/currency-watch.md`, the AI Governance Currency Watch that ships with the `ai-governance-legal` plugin in Anthropic's anthropics/claude-for-legal repository.